Someone who wants to look up where a healthcare claim stands, and to do so without leaving Claude, can find a plugin for that job in the Claude marketplace. Using it depends on having an account with Substrate, which the listing states as a requirement. The plugin is called Substrate Claim Status, and its marketplace page offers it through an "Add to Claude" link.